The CorralData connector for Claude includes five widget tools:

- `list_widgets`
- `get_widget`
- `create_widget`
- `update_widget`
- `bulk_update_widgets`

Widgets are one of three kinds of CorralData object, next to boards and datasets, that Claude can read and write through the connector, as its page in the Claude marketplace states.